A live interview practice app shows replies from `claude-sonnet-5-5` word by word. Its developer wants to log whenever earlier reasoning gets discarded, but the logging code was written for complete responses and has to be told where to look in a stream of events.

The data is `input_transformations`, the array in which the Claude API lists thinking blocks that it dropped or let through while invalid. It appears for models that support thinking when the request sends the beta header `thinking-binding-controls-2026-08-01`.

In a streamed response, the array sits inside the `message` of the `message_start` event. One case overrides it: after a mid-stream fallback, the final `message_delta` event carries the array that counts. The logger should therefore store the value from `message_start`, replace it with the one from the final `message_delta` when a fallback occurred, and write the record after the stream ends.